**Q: I asked Claude's usage analytics for 09:30 to 17:45 and the row covers 09:00 to 17:00. Bug?**

That is the expected behavior. When you omit `time_bucket_width` on the Claude API's beta `GET /v1/organizations/analytics/usage` endpoint, each row aggregates the requested range with `starting_at` and `ending_at` each rounded down to the hour. A start of 09:30 becomes 09:00 and an end of 17:45 becomes 17:00, so an unbucketed report covers whole hours.

If you set `time_bucket_width` to `1d`, `1h` or `1m` instead, each row carries the bounds of its own time bucket. In that case `ending_at` is required, and `1m` limits the range to 24 hours, or 6 hours when grouping by `claude_project_id` or a tag. The endpoint needs a `read:analytics` or Admin API key and is unavailable with HIPAA readiness enabled.